The `enabled_events` field of a Claude API organization webhook endpoint (beta) lists the event types the endpoint receives, and it takes only types that organization webhook endpoints accept, such as `external_key.failed` and `external_key.recovered`. A request that includes an unaccepted type returns a `400`. The accompanying error message enumerates the event types that are accepted.